**Worked example: sharing custom Claude skills with a group on an Enterprise plan**

Priya works in an organization on Claude's Enterprise plan that uses custom roles. She wants the sales group to use her custom skills, which are workflows she creates and uploads so that Claude follows her team's methods.

**Splitting the work.** Her first draft is one skill that covers proposals, call summaries, and quarterly decks. Anthropic's advice is to organize skills by purpose and avoid a single skill meant to do everything, so she rebuilds the draft as three skills, one for each task.

**Finding no way to share.** After uploading them, Priya sees no option to share, so she contacts the organization owner, which is the recommended step in this situation.

**First check: the organization toggle.** The owner opens Organization settings > Skills. The toggle for sharing with groups is off. This is its default state, and the toggle exists only on Enterprise plans, so a Team organization would not have it. The owner turns it on.

**Second check: the role.** Priya still can't share. Because her organization uses custom roles, enabling the toggle was not enough: her role must also have the Share skills with groups capability. Once it is enabled for her role, the option appears.

**Third check: the group.** The sales group is missing from her choices. A group appears only when an owner has turned on the Share resources with this group visibility setting for it. The owner does so, and Priya shares the three skills with the sales group.